**How a shared Claude plugin behaves**

A Claude plugin bundles skills, connectors and sub-agents into one package. When plugin sharing is on for an organization, a member who uploaded or created a plugin in Customize can share it with specific colleagues (Team and Enterprise plans) or with a group (Enterprise plans only).

On the receiving side, the plugin shows up under Shared with you, a section of the Plugins tab in Customize. It carries the name of the person who shared it, and it stays off until the recipient turns it on. From then on its skills work like the skills of any other installed plugin. Before enabling it, the recipient should review it, as they would any plugin that comes from outside Anthropic.

Access is view-only. Recipients can enable and use the plugin, but its contents are closed to editing. Someone who wants different behavior can ask the builder for the change or build their own version. When the builder updates the plugin, each recipient automatically gets the new version the next time they use it.

The Share dialog has a "Copy link" button. The link opens the plugin only for people who already have it shared with them, and everyone else sees a message that it isn't available.

Access ends in three ways. The owner can click the "..." button next to the plugin, select "Share," and click the "x" beside a person or group, which takes the plugin off their list right away. Deleting the plugin removes it for every recipient. A member who leaves the organization automatically loses whatever was shared with them.